AI Social Hub by MakeBox, a plugin in the Claude marketplace, has two setup steps for the user: signing in to MakeBox and connecting their CRM (customer relationship management) location. One condition comes with those steps. MCP (Model Context Protocol) access is a separate subscription, according to the plugin's listing.